**The pre-warm request and its place in application startup**

A pre-warm request is a Claude Messages API call with `max_tokens: 0` that writes a shared prefix, such as a system prompt or tool definitions, into the prompt cache without generating output. Applications typically issue it at launch or repeat it on a scheduled interval. Order matters: real user requests go out only once the pre-warm call has completed, so they find the prefix already cached. The `cache_control` breakpoint belongs on the last block shared with later requests, not on the placeholder user message.